**My Claude button renders as a plain link with a logo. I only copied the anchor markup. What else is there?**

*I'm fairly new to front-end work, sorry if this is obvious.*

You have the HTML half and are missing the CSS half. The sign-in and Linked billing buttons of Claude Platform OAuth (in beta) get their look from a `<style>` block, supplied as `claude-button.html`, that belongs in your page's `<head>`:

```html
<head>
  <style>
    /* the .claude-button rules go here */
  </style>
</head>
```

One exception applies. If your site sends a Content Security Policy that doesn't allow inline styles, don't use the block in the page. Copy the rules from inside it into your own style sheet instead.